A routing layer that chooses among Claude models needs to know each one's limits and what it supports. For Claude Fable 5.2, whose ID on the Claude API is `claude-fable-5-2`, a developer doesn't have to copy that information by hand from a specification table. Limits and capabilities can be queried programmatically, and the interface for doing so is the Models API.